**Memory method names by SDK**

The create, update and retrieve methods for memories in Claude Managed Agents memory stores (beta, persistent across sessions) are spelled differently in each SDK and in the CLI.

| Language | Prefix | Operations |
|---|---|---|
| Python, Ruby | `client.beta.memory_stores.memories.` | `create()`, `update()`, `retrieve()` |
| TypeScript | `client.beta.memoryStores.memories.` | `create()`, `update()`, `retrieve()` |
| Go | `client.Beta.MemoryStores.Memories.` | `New()`, `Update()`, `Get()` |
| C# | `client.Beta.MemoryStores.Memories.` | `Create()`, `Update()`, `Retrieve()` |
| Java | `client.beta().memoryStores().memories().` | `create()`, `update()`, `retrieve()` |
| PHP | `$client->beta->memoryStores->memories->` | `create()`, `update()`, `retrieve()` |
| Rust | `client.beta().memory_stores().memories().` | `create()`, `update()`, `retrieve()` |
| CLI | `ant beta:memory-stores:memories` | `create`, `update`, `retrieve` |